# Post-incident review: an order line with quantity zero

**Summary.** A TypeScript service turns free-text purchase requests into order lines with Claude structured outputs, the Claude API feature that makes a response follow a JSON schema sent with the request. One order line reached the warehouse queue with `quantity: 0`, although the schema said `minimum: 1`.

**Background.** The schema is generated from an OpenAPI spec, and the team had no wish to install Zod. The Claude TypeScript SDK allows for that: `jsonSchemaOutputFormat()` wraps a plain JSON schema so that `client.messages.parse()` accepts it.

```typescript
import { jsonSchemaOutputFormat } from "@anthropic-ai/sdk/helpers/json-schema";
import { orderSchema } from "./generated/order-schema";

const client = new Anthropic();

const response = await client.messages.parse({
  model: "claude-opus-5-6",
  max_tokens: 1024,
  messages: [{ role: "user", content: requestText }],
  output_config: { format: jsonSchemaOutputFormat(orderSchema) }
});
```

**Cause.** The team assumed that this helper did everything that `zodOutputFormat()`, the SDK's helper for Zod schemas, does. The two do share one default behavior: both transform the schema in the same way before it is sent. They differ afterward. `zodOutputFormat()` validates the response, and `jsonSchemaOutputFormat()` performs no validation. The API returns a response that conforms to the schema, but `minimum` is among the constraints that the API doesn't support, so nothing in this path caught the zero.

**Contributing factor.** Because the schema was generated, `response.parsed_output` had the type `unknown`. A developer cast it to the team's own order type, which made the value look checked when it was not. TypeScript infers the type of `parsed_output` from the schema when the schema is declared with `as const`, which this imported schema was not.

**Actions.**

1. Check `quantity >= 1` in application code before queuing a line.
2. Replace the cast with code that narrows the `unknown` value.
3. List the other unsupported constraints in the schema and add checks for them.